Project files in Claude are capped at 30MB per file. The number of files in a project is unlimited, with one condition: their total content must fit within Claude's context window. Additional token limits may also apply, based on the length of the content extracted from those files, so the unlimited count does not mean unlimited content.